**I reorganized my projects folder over the weekend, and now Claude Code says `Marketplace directory not found at path: <path>`. Did one of my plugins get deleted?**

That message is about the marketplace's own directory, rather than a single plugin's folder. A marketplace is a catalog that Claude Code installs plugins from, and for one you added from a local path, the message means that directory moved or was deleted. Your reorganization would fit that cause.

There are two fixes. You can restore the directory, or you can remove the marketplace and add it again from its new location. In a session, the removal command is:

```text
/plugin marketplace remove <name>
```

A missing folder for one plugin inside a marketplace produces a different message, `Plugin directory not found at path: <path>`.